**Q: My manager figures a landing page is about a two-day job, and I'm new enough that I didn't argue. Is that what Anthropic's marketing plugin assumes too? And what about the video and whitepaper we also want?**

No, it allows more time than that. The campaign-plan skill in Anthropic's marketing plugin benchmarks a landing page at 5-7 business days, covering copy, design, development and QA (quality assurance). The other two items are measured in weeks. Video content is benchmarked at 2-4 weeks for script, production and editing. An ebook or whitepaper is also benchmarked at 2-4 weeks, made up of outline, draft, design and review. These figures are the skill's production timeline benchmarks for building a campaign's content calendar.